Which permissions may a household-budget tool ask for at login? Its author ships a terminal version registered as a public client (one that sends no client assertion) and assumes that it gets a shorter menu than the web version.

The menu is the same. For signing in with Claude, which is in beta, the discovery document at `https://identity.anthropic.com/users/.well-known/openid-configuration` has a `scopes_supported` field with four values: `openid`, `email`, `profile`, and `offline_access`. Both client types can request all four, so the terminal tool and the web version can send the same `scope`. `email` and `profile` need `openid`, and `offline_access` needs **Offline access** turned on in the app's **Permissions** tab.

If the author later adds Linked billing, that feature has its own billing scopes, separate from these four.